An amateur astronomy club's bot books telescope nights. To decide when the job is finished, its author told the model to write "DONE" and scans each reply for that word. Members then see the raw response object in place of a sentence.

The Claude API signals this through `stop_reason`. The value `"tool_use"` means that Claude is waiting for a tool result. An agentic loop, which runs requested tools and sends results back, uses that as its condition and exits once Claude stops asking for tools. The answer for the member is in a `text` block of the last response. In the Python SDK:

```python
while response.stop_reason == "tool_use":
    # run the tools and append the reply and results to messages
    ...
    response = client.messages.create(
        model="claude-opus-5-6", max_tokens=1024, tools=tools, messages=messages,
    )

final_text = next(block for block in response.content if block.type == "text")
print(final_text.text)
```

`final_text` is the block, and `final_text.text` is the string to show.